**What kinds of things can be listed under `resources` on a Managed Agents session?**

Three types, distinguished by the `type` field. A `github_repository` entry has the repository's `url`, its `mount_path`, and an optional `checkout` that points to either a branch or a commit. A `file` entry has a `file_id` and a `mount_path`. A `memory_store` entry represents a memory store attached to the session and is identified by `memory_store_id`.

Repository and file entries also carry their own `id`, `created_at` and `updated_at`. Resources are mounted into the session's container, and you supply them through the optional `resources` parameter when calling the beta Create Session endpoint, `POST /v1/sessions`. The returned session object then lists them in its own `resources` array.